**Q: Insight Health came up as a Claude Tag customer. What does the company make?**

Insight Health builds MagicDocs, an AI referral coordinator for specialty medical practices. MagicDocs reads inbound patient documents, which include faxes, referrals, prior-authorization requests, labs, and medical records. From those it extracts the clinical details, matches each document to the right patient, and writes structured data into the EHR (electronic health record). As of Anthropic's September 2026 article "How healthcare organizations use Claude Tag," Insight Health served 1,100+ practices across 56 specialties. The article profiled the company for its use of Claude Tag, which brings Claude into Slack as a teammate, in incident response.